**Q: Three small gripes with the Claude Code terminal: I want Vim keys, I'm colorblind and work on a light background, and the little hints under the spinner distract me. Fixable?**

All three have a key in Claude Code's `settings.json`:

```json
{
  "editorMode": "vim",
  "theme": "light-daltonized",
  "spinnerTipsEnabled": false
}
```

Setting `editorMode` to `vim` gives you Vim keybindings in the prompt. The `light-daltonized` value for `theme` selects the colorblind-friendly light theme. With `spinnerTipsEnabled` set to `false`, the tips that rotate under the spinner are hidden.

These are personal preferences, so `~/.claude/settings.json` is the natural home for them, and from there they apply to every project you open. Keys you leave out keep their defaults.